A logistics company runs a nightly report agent built on the Claude Agent SDK. One morning Tomás notices that the report finished on schedule but contains nothing from the shipment tracker, which the agent reaches through an MCP (Model Context Protocol) server. He had assumed that a login problem would stop the whole run.

The run keeps going. When a configured MCP server returns an authorization challenge and Claude Code has no token to send, the SDK reports that server as `needs-auth` or `failed`. In either case, the agent run continues without that server's tools. `needs-auth` means Claude Code found no usable sign-in, while `failed` with certain error messages means it couldn't read its credential store. Tomás can check which applies by polling `mcpServerStatus()` in the TypeScript SDK or `get_mcp_status()` in Python.